The zero-replay warning in `drop_block_probe.py` fires when a conversation's maximum replayed-thinking count is zero. The script replays a test slice, a set of captured Claude API conversations, to see whether thinking blocks fail the preserved-thinking check on models such as Claude Fable 5.1. A slice that never sends a thinking block back cannot fail, so its perfect score reflects the slice and proves nothing about the harness that built the requests. Check the replayed-thinking count before any other number, and do so on every run.